A 400 that lacks an error code, on an Admin API request about an admin, first points to the credential and the address it was sent from. Check both against the conditions for managing admins: for example, an `ant` CLI token must belong to an admin and, with IP allowlisting on, be used from a listed address. If the conditions are met, the Claude Console organization might not support managing admins through the API, and the next step is to try the Claude Console.